Fallback entries lose most of their per-model settings in a stream when the SDK is TypeScript, C#, Java or Ruby. A fallback entry is one model, with optional settings, in the list that Claude Platform's beta client-side fallback middleware uses to retry a refused request. In streaming mode those four SDKs apply just two fields from the entry: `model` and `speed`. For any other value, set it on the request, or turn streaming off for that request.